**`put-trusted-access-program-account-enrollment` went through and the status says `enabled`. Done with ZDR on Amazon Bedrock?**

Not yet. That status means the AWS account is opted in to zero data retention (ZDR) for your end customers, and more work follows:

1. Check the models you use, in each AWS region you use.
2. Set the account's retention mode to `none` where that's allowed. Leave the mode alone if the account or project serves Claude Fable, or if a checked model's `allowed_modes` lacks `none`, and contact your Anthropic account team. Ask them first if the account or a project is set up for Enterprise Frontier Safeguards.
3. Ask your Anthropic account team to confirm that ZDR is on.

Eligible end customers' traffic moves into the account only after that confirmation.